**Trailing slashes in `sandbox.filesystem` lists**

In the `sandbox.filesystem` lists, which set the paths that Claude Code's sandboxed commands can read and write, Claude Code strips a trailing slash from a directory path. The entries `~/.aws` and `~/.aws/` therefore match the same directory. Either spelling works in arrays such as `denyRead` or `allowWrite`.

```json
{"sandbox": {"filesystem": {"denyRead": ["~/.aws/"]}}}
```